The `pattern` field in a `prefix_diff.py` verdict is the script's guess at what kind of edit occurred between two consecutive Claude API requests, worded in the API's vocabulary. It helps diagnose preserved-thinking breaks on models such as Claude Fable 5.1 and Sonnet 5.5+, where edits to earlier content invalidate later thinking blocks. It is not authoritative: if it differs from the API's own response header, the header wins. In this verdict the guess is `system_rerendered`:

```text
kind=system_changed; pattern=system_rerendered; sections=system; changed_validated=system.0
```